**Message threads: limitations, pricing, and platforms**

Message threads keep a conversation on the server so that Claude Messages API requests can send only new messages. The feature is in beta with the header `message-threads-2026-08-12`. There is no API to list, read, or delete a thread. Threads do not change pricing or rate limits. They are available on the Claude API, Claude Platform on AWS, Claude Models on Google Cloud (Anthropic managed), and Claude in Microsoft Foundry.